**Authorization server route: deployment checklist**

The authorization server route, which lets a Claude Enterprise MCP tunnel carry Claude's OAuth calls, comes with three deployment rules. Carry out the steps on each cluster or host that runs the tunnel stack. If you deploy with Argo CD, switch automated sync off while you do them. Confirm that the proxy's server certificate covers the route's new hostname: a wildcard certificate, such as the one from the setup component, does so already, and any other kind has to be renewed with a certificate that also covers it.